**Q: We're migrating a Java build from Maven to Gradle. What do the dependencies for Claude Models on Google Cloud (Anthropic managed) look like on each side?**

Both tools need the same pair of artifacts at version `3.27.0`. Together they give you `GoogleCloudBackend`, the Java form of the SDK client for this offering, which is in beta. The Maven version uses groupId `com.anthropic`:

```xml
<dependency>
    <groupId>com.anthropic</groupId>
    <artifactId>anthropic-java</artifactId>
    <version>3.27.0</version>
</dependency>
<dependency>
    <groupId>com.anthropic</groupId>
    <artifactId>anthropic-java-google-cloud</artifactId>
    <version>3.27.0</version>
</dependency>
```

The Gradle equivalent takes two lines:

```kotlin
implementation("com.anthropic:anthropic-java:3.27.0")
implementation("com.anthropic:anthropic-java-google-cloud:3.27.0")
```

Carry over both entries when you migrate: the main `anthropic-java` artifact and the `anthropic-java-google-cloud` artifact.